Starting a Claude Managed Agents (beta) session from Java with a typed agent reference and async tools calls for three imports that share one package:

```java
import com.anthropic.models.beta.sessions.BetaManagedAgentsAgentParams;
import com.anthropic.models.beta.sessions.BetaManagedAgentsSessionAsyncToolsEnabledParams;
import com.anthropic.models.beta.sessions.SessionCreateParams;
```

Defining the agent draws on another group: `BetaManagedAgentsModel`, `BetaManagedAgentsAutoPolicy` (Java SDK 2.63.0 or newer), `BetaManagedAgentsWebFetchToolConfigParams` and `BetaManagedAgentsWebSearchToolConfigParams`. That group is found in `com.anthropic.models.beta.agents`, while the session group lives in `com.anthropic.models.beta.sessions`.